**Where the citation rule and the batch ranking guidance live**

Guidance on the five evidence sources for a machine failure, on reading each of them, and on the citation rule is kept in `reference/evidence-sources.md`, which is loaded during Steps 2 to 5. Guidance on ranking bad actors across every asset, including the coverage traps of that ranking, is kept in `reference/bad-actor-mode.md` and loaded at Step 9. Both files belong to `breakdown-diagnosis`, a skill in Anthropic's Claude for Manufacturing plugin.